**Q: I've run release management for years, and my instinct is that a prompt edit on a live agent belongs in the same pipeline as any other production change. Do Anthropic's engineers see it that way?**

They do. Anthropic's forward deployed engineers help an agent's owner bring the agent into the company's existing release process. Changes to prompts, tools, or the model are then reviewed, tested against the eval suite (the test cases and graders that score the agent), and rolled out in stages, as they would be for any other production system. In some cases the engineers review these release processes and governance frameworks ahead of the build and recommend changes to adapt them for agent building.